Amazon Bedrock (bedrock-runtime), Claude Platform on AWS, Claude Models on Google Cloud (Anthropic managed), Claude Models on Google Cloud (Google managed) and Microsoft Foundry hosted on Anthropic have identical support for extended thinking. That legacy feature lets a Messages API request set a reasoning budget with `budget_tokens`. Each of the five offerings marks Claude Opus 4.5 and Claude Haiku 4.5 as available, and each marks Claude Opus 4.6 and Claude Sonnet 4.6 as deprecated.